`integrate-arcjet-guard-claude-agent-sdk-py` is a skill in the Arcjet plugin for Claude that integrates Arcjet Guard into the Python Claude Agent SDK. It relies on two mechanisms. Authored `@tool` functions are wrapped with `guard_tool`. Separately, `guard_hooks` is used for `UserPromptSubmit` on the inbound side, plus `PreToolUse` on built-in and MCP tools that are not wrapped.